Path traversal protection is the security measure for applications that implement the Claude API's memory tool, available on Claude 4 and later models. It means restricting every memory operation to the `/memories` directory. The tool is client-side, so the application's handler is the code that runs the operations Claude requests, and that handler must reject any path that falls outside `/memories`.